Hosting by Anthropic is available at two scales on Claude Platform. At the smaller scale, Anthropic runs an individual capability like web search or code execution, which the developer declares in the `tools` array; these are server tools. A developer who wants that approach for a whole agent, not merely for one of its tools, is looking for managed agents, which extend the hosted model all the way up.